**Q: An RFQ can sit for days. How does the claude-for-manufacturing intake form show where it stopped, and does passing Gate 3 once clear the whole inquiry?**

Three fields track progress through Chain 1, the plugin's RFQ-to-quote chain. `paused_at_step` gives the step the inquiry is waiting at, or null while it runs. `waiting_on` is required when `paused_at_step` is set and says who or what is holding it, for example "Example Valve: answers to questions 2 and 5" or "estimator: Gate 2". `gates_passed` is required but may be empty, and it lists each gate passed with `gate` (1 to 4), `by` and `at`.

A Gate 3 pass is limited in scope. Its entry also names the `lines` and `revision` it covered, and it covers nothing else.